# Decision Guide: Which Request Form Updates Your External Storage?

Update External Storage is a beta organization endpoint that renames an External Storage (a bucket in the organization's own cloud account) or clears its name. The path, `/v1/organizations/external_storage/{external_storage_id}`, is the same on the Claude API and on Claude Platform on AWS. The host, the authentication and sometimes the ID differ.

| | Claude API | Claude Platform on AWS |
|---|---|---|
| Host | `api.anthropic.com` | `aws-external-anthropic.$AWS_REGION.api.aws` |
| Authentication | `Authorization: Bearer $ANTHROPIC_API_KEY` | curl `--aws-sigv4` and `--user` with AWS keys |
| Extra headers | none | `x-amz-security-token`, `anthropic-workspace-id` |
| ID in the path | starts with `estrg_` | bucket ARN when `provider_config.type` is `aws`; otherwise starts with `estrg_` |

**If you call the Claude API directly**, send:

```bash
curl https://api.anthropic.com/v1/organizations/external_storage/$EXTERNAL_STORAGE_ID \
    -H 'Content-Type: application/json' \
    -H 'anthropic-version: 2026-10-21' \
    -H 'anthropic-beta: efs-2026-10-01' \
    -H "Authorization: Bearer $ANTHROPIC_API_KEY" \
    -d '{"display_name": "x"}'
```

**If you go through Claude Platform on AWS**, switch to the AWS host and replace the `Authorization` line with these four:

```bash
    --aws-sigv4 "aws:amz:$AWS_REGION:aws-external-anthropic" \
    --user "$AWS_ACCESS_KEY_ID:$AWS_SECRET_ACCESS_KEY" \
    -H "x-amz-security-token: $AWS_SESSION_TOKEN" \
    -H "anthropic-workspace-id: $ANTHROPIC_AWS_WORKSPACE_ID" \
```

Both forms keep the JSON body and the two Anthropic headers shown in the first command. The `anthropic-beta` header is an array of beta names and carries `efs-2026-10-01` here, while `anthropic-version` is optional and is set to `2026-10-21`.